**Q: I'd love to eyeball old code next to new code after a transform. Does the code-modernization plugin show that? Our legacy files have some hardcoded passwords, so I'm a little nervous.**

It does. Step 4 of `modernize-transform` has Claude show one representative behavior side by side, using this command:

```
diff -y --width=160 <(sed -n '<lines>p' <legacy file>) <target file>
```

The `sed` call extracts the chosen lines from the legacy file, and `diff -y` prints them beside the target file. On credentials, Claude is told never to pick a credential-bearing range and to mask any credential-like literal in the module's `TRANSFORMATION_NOTES.md`. The reason is that those notes live in `modernized/` and get committed.